**`oidc.additional_authorized_parties` (Claude apps gateway)**

`additional_authorized_parties` is an optional field in the `oidc` block of `gateway.yaml`. It lists extra `azp` values that the Claude apps gateway accepts beyond its own `client_id`, where `azp` is the OpenID Connect authorized-party claim. The field exists for Keycloak broker and token-exchange flows.

```yaml
oidc:
  additional_authorized_parties: [other-client-id]
```